Marta builds a tutoring site where students join video lessons inside a web page. One afternoon a student reports that the lesson never loads and the page eventually gives up. Marta wants a short troubleshooting guide for exactly this kind of failure.

The Zoom plugin for Claude includes one. It is a partner-built plugin in Anthropic's knowledge-work-plugins repository on GitHub, made for planning, building and debugging Zoom integrations. Among its Meeting SDK web references is a page titled "Web: Joining Meeting Timeout / Browser Restriction", which covers join timeouts and browser restrictions. The file is at:

```
partner-built/zoom-plugin/skills/meeting-sdk/web/references/web-timeout-browser-restriction.md
```

The page fits Marta's problem because it lists the error messages commonly reported, quick questions to ask, common root causes and four practical debug steps.